`tres-export-3rd-party-contacts` is a skill in the TRES Finance plugin for Claude Code. It pulls every 3rd-party address, meaning an address the organization does not own, out of a TRES Finance environment and exports the list as an XLSX workbook that helps the user build a contacts list. The work is divided: Claude extracts the unidentified addresses, removes duplicates and adds activity data, and the user only has to label each address.